**Q: Who makes the Bluesky Posts Skills plugin, and what does its "Verified" label tell me?**

Automations.app makes the Bluesky Posts Skills plugin, whose full name is Bluesky Posts Skills by Automations.app. In the Claude marketplace it appears under two categories, Marketing and Websites. Its developer tier is Verified. According to the marketplace, "Verified plugins come from developers whose identity Anthropic has verified." For this plugin, then, the label tells you that Anthropic has verified the identity of the developer, Automations.app.